**The revenue tables and the new channel**

Mei runs finance operations, and her company's revenue tables live in BigQuery. She has just created a Slack channel for the quarterly planning group and wants members to ask Claude for revenue graphs there. She needs to know what has to be in place first.

For Claude Tag to chart metrics from those tables, the channel must have a data warehouse connection. A data warehouse is the database where analytics tables live; BigQuery and Snowflake are examples. The connection is required because it runs the queries behind each chart. Mei can check by posting `@Claude what can you access from this channel?`, and an admin can add the connection if it is missing. Charts drawn purely from the channel's own Slack history are the exception, since they need no connection.